A logistics startup generates its agent settings with a slow in-house script and connects that script to `ant`, the Claude API's command-line tool, with a `|`. On some runs the generated settings seem to be missing from the request, yet the terminal shows no warning.

Timing explains this symptom. When a request document reaches stdin too late, the `ant` CLI can send the request without the document and say nothing about it. A body that another command produces should therefore not be piped. The fix has two steps: write the output to a file, then redirect the file into the command.

```bash
./make-config > body.json
ant beta:agents create < body.json
```

Here `make-config` stands for the startup's own script, and `ant beta:agents create` targets the beta agents resource. The document is complete on disk before `ant` starts.